`mid-conversation-system-clear-at-2026-08-21` is the beta header that the Claude API requires for turn-scoped system messages. These are `role: "system"` entries in the `messages` array marked with `clear_at: "next_user_message"`, which the API clears once a later user message exists. The feature is in beta. In the Python SDK, the header value is passed to `client.beta.messages.create` in a list:

```python
betas=["mid-conversation-system-clear-at-2026-08-21"]
```